Film crews plan a shoot with a scheduling assistant over many turns. On the afternoon that the location-booking vendor deploys a new tool, conversations already in progress hit a 400 error, though nothing in the app changed.

The assistant uses the MCP connector (beta), through which the Claude Messages API calls tools on remote Model Context Protocol servers. Such a server is free to alter its tools at any moment. When the tool list isn't pinned and it changes mid-conversation, the following request can fail the prefix check on thinking blocks, and the API answers with a 400.

Pinning the tool list (beta) addresses this, because a change on the server then doesn't alter what Claude receives partway through. Send `mcp-client-2026-09-15` or `mcp-client-2026-11-21` as the single MCP beta header. Then either return each assistant message unchanged under that same header, or fill the `tools` field of the server's `mcp_toolset`.